**Will a backup model still be able to call my MCP connector and the advisor tool, or does it only produce plain text?**

It can call them. In the Claude API's server-side fallback beta, server tools, the MCP connector, and the advisor tool all carry over to the fallback model. Compaction and context editing carry over as well, with one exception: if a compaction summary is declined, that summary doesn't fall back.

Watch out if you drive the loop with the tool runner. It works with `fallbacks` when you aren't streaming, but a stream can fail after a fallback has happened. For tool runner requests that set `fallbacks`, non-streaming calls are the case that works.